One edited string on the request side and one review on the response side take an application off the legacy version of Claude's code execution tool. The review concerns apps that read responses in code, because the Claude API returns different result block types once the tool is upgraded. The edit is in the tool definition, where `"type": "code_execution_20250522"` becomes `"type": "code_execution_20250825"`. In the Python SDK, the finished definition reads:

```python
tools=[{"type": "code_execution_20250825", "name": "code_execution"}]
```